Marta, an office manager tidying up the company wiki, has forty outdated event pages to remove through a script. She is nervous that one call might wipe them out for good.

By default it won't. In Confluence Cloud, `DELETE /api/v2/pages/{id}` moves a page to the trash, which is a soft delete. The endpoint reference in the confluence-api skill, from Anthropic's claude-tag-plugins repository, lists two boolean parameters that change the behavior. `purge` makes the deletion permanent and requires admin. `draft` deletes a draft.

```
DELETE /api/v2/pages/12345               # move to trash
DELETE /api/v2/pages/12345?purge=true    # permanent, requires admin
DELETE /api/v2/pages/12345?draft=true    # delete a draft
```

Marta's script uses the first form, with no parameters, so her forty pages go to the trash instead of being removed permanently.